**Q: What's inside `BetaThinkingCapability`?**

In Claude's beta Models API, `BetaThinkingCapability` describes a model's thinking support with two fields. The `supported` boolean says whether the model supports the capability. The `types` field is a `BetaThinkingTypes` object covering the supported thinking type configurations, with entries for four types: `adaptive`, `between_tools`, `disabled` and `enabled`. Every one of those four entries is a `BetaCapabilitySupport` object, which has a single `supported` boolean. Here is the shape, with illustrative values:

```json
{
  "supported": true,
  "types": {
    "adaptive": { "supported": true },
    "between_tools": { "supported": false },
    "disabled": { "supported": true },
    "enabled": { "supported": false }
  }
}
```